**`client_tool_results.except.tools`**

`except.tools` under `client_tool_results` is a read-only list in the Anthropic Terraform provider's `anthropic_beta_agents` data source. It names the tools whose results do not contribute URLs that the `web_fetch` tool may fetch.

```
items.tools.agent_toolset_20260401.configs.web_fetch.url_sources.client_tool_results.except.tools
```

The list has between 1 and 128 entries, each with a different name. An empty list is rejected; "all" is what is used to leave out no tool's results.